A note-taking app has a model picker, and its developer keeps a hand-written list of which Claude models get the "read this link" button. She also wants a help-page entry describing the feature accurately.

The list can go: the web fetch tool, which retrieves webpages and PDFs, is available on every Claude model.

For the help page, web fetch is eligible for zero data retention (ZDR), with conditions. Restrictions apply to Covered Models. Website publishers might retain request data, such as fetched URLs and request metadata, under their own policies. Version `web_fetch_20260209` and later are not eligible for Legacy ZDR or EFS ZDR by default, because they use dynamic filtering, in which Claude runs code to filter content before it reaches the context window. Setting `allowed_callers` on the tool turns dynamic filtering off:

```json
{"type": "web_fetch_20260318", "name": "web_fetch", "allowed_callers": ["direct"]}
```